**Cognee Memory: a knowledge graph memory for Claude Code**

Cognee Memory is a plugin in the Claude marketplace that gives Claude Code a memory held in a Cognee knowledge graph. Its listing names three capabilities: session-aware storage, auto-routing recall and persistent learning across sessions. The plugin supports local mode and Cognee Cloud.

Seven named components come with it: cognee-code, cognee-digest, cognee-forget, cognee-remember, cognee-search, cognee-standup and cognee-recall. Two of them change what the memory holds in opposite directions, one by adding data and the other by removing it.

The first, cognee-remember, stores data permanently in the knowledge graph. It accepts a data category, which is one of user, project or agent. The category tags the stored data with the correct `node_set`, so that later retrieval can be filtered.

Its counterpart is cognee-forget, which takes data out of Cognee memory. It is intended for moments when the user asks to forget, delete or remove something from memory. The listing gives two sample requests: "forget what we talked about tennis" and "delete that from memory".

Alongside the components, the plugin uses eight hooks, each tied to an event in Claude Code. SessionStart and SessionEnd run at the two ends of a session. UserPromptSubmit runs when a prompt is submitted, and Stop runs when Claude finishes responding. PreToolUse and PostToolUse run before and after a tool call, and PreCompact runs before a conversation is compacted. The eighth hook is StopFailure.